`client.beta.messages.create` is an example of the beta Messages method, the call that the client-side fallback middleware acts on. Client-side fallback is a beta Claude Platform SDK feature that retries a refused request on the models that a developer lists. Its reach is limited to the beta namespace: any call made outside that namespace passes through the middleware untouched, so a refusal on such a call is never retried.